**Commit message: fix per-request timeouts for streamed and non-streamed Claude API calls (PHP SDK)**

The summary endpoint streams with `createStream()` and passed a Guzzle client under `'transporter'` in that call's `requestOptions:`. The Claude API PHP SDK ignores `'transporter'` there. This commit switches to `'streamingTransporter'`:

```php
use GuzzleHttp\Client as GuzzleClient;

$requestOptions = [
    'streamingTransporter' => new GuzzleClient([
        'timeout' => 5.0,
        'stream' => true,
        'read_timeout' => 20.0,
    ]),
];
```

Why each Guzzle option is present:

- `'stream' => true` must stay. Without it, our code receives nothing until the full response is in, and the 5-second timeout covers the stream from start to finish.
- `'timeout'` now limits only how long we wait for the response to begin. It does nothing about a stream that has started and then goes quiet.
- `'read_timeout'` handles that mid-stream stall. Its error originates in the HTTP client, not the SDK, so a handler that catches only SDK exceptions won't see it.

The tagging endpoint uses plain `create()` with a 4-second Guzzle timeout and the default `maxRetries` of 2. Its comment claimed a worst case of 4 seconds, which was wrong. Attempts that time out are retried, so the call can run for 4 × (2 + 1) = 12 seconds plus backoff. The comment is corrected.

That endpoint also lacked a handler for the final failure. It now catches `Anthropic\Core\Exceptions\APIConnectionException`, the exception that the SDK throws when a call has timed out and no retries are left, and returns a "try again later" message.